# Troubleshooting Backspace in the Claude Code CLI

**Symptom 1: on Windows, one press of Backspace removes a whole word from the prompt.**

The cause is the code your terminal sends for the key. Some terminals send the control character `^H` for an ordinary Backspace. On Windows, Claude Code interprets a Backspace arriving as `^H` as Ctrl+Backspace, the shortcut that deletes the previous word. There are two exceptions: Claude Code does not apply that reading when `TERM_PROGRAM` is `mintty` or when `TERM` is `cygwin`.

To fix it, set this environment variable:

```
CLAUDE_CODE_BS_AS_CTRL_BACKSPACE=0
```

With the value `0`, Backspace erases a single character, and so does Ctrl+H.

**Symptom 2: on macOS or Linux, Ctrl+Backspace removes only one character.**

This is the mirror image of the first problem. On macOS and Linux, Claude Code treats `^H` as plain Backspace. If your terminal emits `^H` when you press Ctrl+Backspace, Claude Code sees an ordinary Backspace and erases one character. The same variable solves it, with the opposite value:

```
CLAUDE_CODE_BS_AS_CTRL_BACKSPACE=1
```

**Quick check**

| Platform | What you see | What the terminal sends `^H` for | Value to set |
| :- | :- | :- | :- |
| Windows | Backspace deletes a word | Plain Backspace | `0` |
| macOS or Linux | Ctrl+Backspace deletes one character | Ctrl+Backspace | `1` |

The value `1` addresses only the case in which the terminal sends `^H` for Ctrl+Backspace.